**How is an admin sign-in in the `ant` CLI different from the ordinary one, and who's allowed to do it?**

The difference is reach. A usual `ant auth login` works in one workspace, while an admin sign-in, one that carries the `org:admin` scope, can make changes across your whole organization.

Two requirements apply. Signing in with the `org:admin` scope takes the admin role in the organization. Managing the organization from the CLI, such as with the organization commands for the Admin API, takes the latest version of `ant`, so update an older install first.

With both in place and the admin sign-in done, you can run organization commands. This one lists your organization's members:

```bash
ant organization:users list
```